**My key is named for "org data", so why wouldn't that include people?**

*Users belong to organizations, so I figured `read:compliance_org_data` lets a Compliance Access Key crawl everything: organizations, roles, groups, members. Is a second permission really needed?*

It is. The Compliance API splits its directory between two scopes, which are the permissions attached to a Compliance Access Key:

- `read:compliance_org_data` covers the organization directory and settings endpoints.
- `read:compliance_user_data` covers the user, user-preference, and group-member endpoints.

With only `read:compliance_org_data`, your crawl can list organizations, but List organization users (`GET /v1/compliance/organizations/{org_uuid}/users`) answers 403 Forbidden. Group members and user preferences also fall under the user scope. For a full enumeration of the directory, create the key with both scopes.